**Q: "Confidence high" on a Claude Security plugin finding means every verifier agreed, right?**

Yes. In the Claude Security plugin for Claude Code, uncertainty about a finding goes in the `confidence` field, which holds a word: `low`, `medium` or `high`. The vote of the verification panel, the agents that check each finding, clamps that value, and only a unanimous panel earns `high`. The rule is enforced twice. The workflow has already lowered any `high` that lacked unanimity, and `render_report.py`, the script that generates the machine-readable companion files, lowers it again if the report writer raises it. Confidence is distinct from severity, which the plugin's report spec reserves for exploitability and impact.